**Pairing session: "I already set `max_tokens`"**

Two developers are reading a service that calls the Claude API with Resumable Messages, the beta feature (header `resumption-2026-10-08`) that lets a paused turn continue through a resuming request. The service resumes every pause in its own loop.

**Ines:** The cost of a turn is bounded. I set `max_tokens`, I set `server_timeout_minutes`, and the server tool has `max_uses`.

**Tomas:** All three stop at the edge of one request. None of them limits the turn as a whole, and your loop keeps sending requests.

**Ines:** Is every one of those requests charged?

**Tomas:** Each request of the turn that the API serves is billed, at the model's rates from model pricing. Retries are billed as well. On a cloud platform you'd look up cloud platform pricing instead.

**Ines:** Then I could multiply the cost of the first request by the number of pauses.

**Tomas:** That estimate can miss. The earlier output makes the prompt larger as the turn goes on, and on some models it can trigger long context pricing for a resuming request.

**Ines:** So what bounds the turn?

**Tomas:** A limit that you choose. After each request, add its `usage` to a running total for the turn, and stop resuming once the total reaches your limit.

**Ines:** Our other service has no loop. The SDK resumes automatically there.

**Tomas:** That one needs the SDK's limit on resuming requests set, because that's the control for automatic resumption.